At a marketing agency, Claude's client configurations reach Slack in several ways. Some sit on one channel, one covers a whole workspace, and another applies to channels by their names. A developer building an admin dashboard wonders which of these the dashboard can edit.

None of these attachments blocks the edits. Each configuration is a Claude Tag Bundle, and the Claude Tag API (beta, Claude Enterprise organizations only) can change a Bundle attached to any of the following:

* Channels
* Group direct messages
* Workspaces
* Slack defaults, meaning Claude Tag's **Slack** page in claude.ai

The name-based case is a channel rule, which applies a Bundle to channels by name. A channel rule doesn't prevent API changes either, so the dashboard can offer editing for that Bundle too. Most other attachments, such as one to a project, are unsupported, and the on-call Bundle's contents remain off limits.